The telemetry destinations API, part of the Admin API on Claude Platform, manages the OTLP endpoints that receive Claude API spans. Beyond creating a destination, its methods list, test, change, or delete destinations, and add or remove one workspace. In a create request, set `traces.max_content_bytes` to a size in bytes that your observability platform accepts. The C# and Go SDKs call the field `Traces.MaxContentBytes`, and the Java and PHP SDKs call it `traces.maxContentBytes`.